Hours can pass between the start of an autonomous run and its end. Code that blocks on the result is tied up for that whole period, whereas scheduled jobs can look in on the run without waiting on it. This length of run is possible with Claude Fable 5, so teams adopting the model should think about restructuring their harness, the code that manages the run, around asynchronous checks rather than a blocking wait.